A consultant follows a coding session on her laptop from her phone using Remote Control, the Claude Code feature that connects phones and claude.ai/code to a running session. One afternoon she signs the laptop in to a different claude.ai organization, and hours later the session fails with a puzzling HTTP 404.

Claude Code 2.1.234 replaced that misleading error. Signing the computer in to a different claude.ai account or organization now stops the running session within seconds and says why.

The release also addressed effort settings. An effort level picked on a phone or on claude.ai/code now applies to sessions hosted in the terminal, in Claude Code Desktop or in VS Code, and the session publishes its effort level to connected clients.